Before rolling out a rule that keeps his students off Opus 4.6, a bootcamp instructor named Kofi wants proof that it actually stops anyone. His rule is a Claude Code PreModelSwitch hook, an event in v2.1.251 or later that runs before a requested model switch and blocks it by exiting with code 2 after writing a message to stderr.

The check takes one command. Kofi opens a session that is running some other model, then asks for the forbidden one:

```
/model claude-opus-4-6
```

With a working hook, the session stays on its current model. Claude Code reports that a PreModelSwitch hook blocked the switch and gives the hook's message as the reason, for example "Opus 4.6 is retired for this project. Use a newer model." For a hook that blocks another model, he passes that model's name to `/model` instead.